Have a name for the key and its full resource name ready before registering a Google Cloud KMS key for customer-managed encryption keys (CMEK) on Claude Platform or Claude Enterprise. They go into **Display name** and **Key resource name**, and the provider is **Google Cloud KMS** (Claude Platform may not ask for it). The dialog box also shows an **Organization label**, which your key must carry, so compare the two ahead of clicking **Add**, a click that is irreversible on Claude Enterprise. The button that opens this flow is **Add key**.